**Linking a test AWS account as a trial run**

*Q:* We're preparing for end customers to apply to Anthropic for zero data retention (ZDR), and we serve Claude on Amazon Bedrock, Google Cloud and Microsoft Foundry. I'd like to link a scratch AWS account, then detach it afterward. Is linking the same on all three?

*A:* Don't count on detaching it. On Amazon Bedrock you need linked AWS accounts, and on Claude Models on Google Cloud (Google managed) you need linked Google Cloud projects; you can't unlink either kind yourself. Microsoft Foundry differs: ask your account team to link your Foundry organization. For any cloud platform, contact the account team before accepting the Platform Zero Data Retention terms, as they might need to set up access first.